Interactive connectors are a Claude feature that Anthropic launched earlier in 2026. In their first form they brought a small live view of a tool into Claude. An update on November 10, 2026 extended them: where a connector supports it, the whole tool can now open next to the conversation, going beyond the small view that the original launch offered.